Guests chatting with a ski-resort concierge ask about lift hours first and lessons later. When lessons come up, the backend adds a booking function and hands the chat to another Claude model. Logs show the whole conversation reprocessed at that moment.

Both moves break Claude API prompt caching, which reuses a request's prefix only while its bytes match exactly. Prompts render as `tools`, then `system`, then `messages`, which puts tool definitions at position 0. Adding, removing or reordering a tool therefore invalidates the entire cache. Caches are also scoped to a model, so switching models has the same result.

The concierge should pick one model for the conversation and send the complete tool list, booking function included, from the first request to the last. Sorting tools by name keeps their serialization deterministic, and a shift toward lessons can be signaled as message content.